"We don't sell your data." That single line was the whole policy Ngozi had drafted for her local MCP server, a recipe-costing tool for bakers that runs on the user's machine. She was preparing it for the Claude Connectors Directory and wondered whether it said enough.

It doesn't. The privacy policy of a local connector in the directory has to cover five subjects:

1. Data collection practices
2. Usage and storage
3. Third-party sharing
4. Data retention
5. Contact information

Her sentence touches third-party sharing at most. An incomplete policy, like a missing one, results in immediate rejection, so she writes something for each subject. Because the directory no longer takes local servers packaged as MCP Bundles (MCPB), the server itself reaches the directory inside a plugin.